**Decision guide: output style, CLAUDE.md or hook in Claude Code?**

Three Claude Code features are easy to confuse, because each one shapes what happens in a session. Sort your need by what kind of thing it is.

*You keep repeating a request about how Claude should respond.* Use an output style, a set of instructions for Claude's role, tone and response format. Typing "skip the recap," "tell me why you did that" or "just start, don't ask" in prompt after prompt is the sign. A style applies the preference for the entire session, and built-in styles already cover shorter responses, explanations of each change, and starting work without routine questions.

*You want Claude in a different job.* Write a custom output style. If the session is for editing prose or analyzing data, a custom style can make Claude a writing assistant or a data analyst instead of a software engineer.

*Claude needs to know something about your project.* Put it in CLAUDE.md. Project knowledge belongs there, not in an output style.

*Something must happen every time, or must be stopped.* Use a hook. An output style is only instructions for Claude to follow, and it carries no guarantee that an action always happens or never happens. Formatting after each edit and blocking a command are both hook jobs.

| Need | Feature |
| :- | :- |
| Shorter answers all session | Built-in output style |
| Claude as a data analyst | Custom output style |
| Facts about this project | CLAUDE.md |
| Format after every edit | Hook |
| Block a command | Hook |